Forty places in a warehouse inventory system call Claude, and the developer is tired of repeating the same workspace ID in each one. She would like to write it once.

A middleware in the Claude API PHP SDK solves this. It is a function that takes a PSR `RequestInterface` and a `callable $next`, can alter the request, and returns `$next($request)`, a `ResponseInterface`. It is registered in the `'middleware'` array of the client's `requestOptions:`.

```php
use Anthropic\Client;
use Psr\Http\Message\RequestInterface;
use Psr\Http\Message\ResponseInterface;

$workspaceMiddleware = function (RequestInterface $request, callable $next): ResponseInterface {
    if (!$request->hasHeader('anthropic-workspace-id')) {
        $request = $request->withHeader('anthropic-workspace-id', 'wrkspc_...');
    }

    return $next($request);
};

$client = new Client(requestOptions: ['middleware' => [$workspaceMiddleware]]);
```

The `hasHeader()` check means `anthropic-workspace-id` is added only when the request lacks it. This setup is meant for an API key that isn't scoped to one workspace.